`tool_addition` / `tool_removal` blocks, which change the tool set mid-conversation on the Claude API without invalidating the prompt cache, are supported on these models:

- Claude Opus 5, Opus 5.6, Opus 5.5 and Opus 4.8
- Claude Fable 5, Fable 5.1 and Fable 5.2
- Claude Mythos 5, Mythos 5.1 and Mythos 5.2
- Claude Sonnet 5.6 and Sonnet 5.5
- Claude Haiku 5.5

Claude Sonnet 5 is excluded. On every listed model the feature sits behind the beta header `mid-conversation-tool-changes-2026-07-01` or `inline-tools-2026-09-15`.